Three properties make an eval usable for iterating on a Claude-powered app. It can be launched as a command-line script, it feeds the app a prompt set that stays fixed, and it prints a score. The launch command and the location of the per-case results also have to be known. A script meeting that description is what `/claude-api hillclimb` calls a runnable eval.